"Applications" is one of the five components of the sandboxed computing environment for Claude's computer use tool (`computer_toolset_20260801`). It refers to Linux programs installed in the sandbox ahead of time so that Claude can use them to complete tasks. Examples include Firefox, LibreOffice, text editors and file managers. Claude works with these programs by viewing screenshots and requesting mouse and keyboard actions, which the developer's application performs in the environment.